The `investigation-query` skill of Anthropic's claude-for-legal `employment-legal` plugin covers the case where an investigation log holds nothing relevant to the attorney's question. It tells Claude to say so explicitly, using this form: "I have not seen any information on [topic] in this investigation log ([N] entries reviewed)". The placeholders stand for the subject asked about and the number of entries reviewed. Claude is also told to offer to flag the missing topic as a gap.